**My scheduled agent didn't run last night and there's no session to look at. Where would I even see that it tried?**

Look at the deployment runs. In Claude Managed Agents (beta), each attempt by a scheduled deployment to trigger generates a deployment run record, which tracks success or failure independent of the session lifecycle. That's why a record can exist when no session was created. Triggers can fail, for example, when the `environment` resource has been archived or when session creation is rate-limited.

In Python, list them like this:

```python
for run in client.beta.deployment_runs.list(deployment_id=deployment.id):
    print(run.created_at, run.session_id or run.error.type)
```

One exception: if the deployment's agent is archived or deleted, the deployment gets archived and no run is recorded.